For bugs that span an entire codebase, Anthropic recommends a tool that doesn't wait for the next instruction as traditional coding assistants do. While the developer attends to other tasks, the tool carries out the steps of a debugging workflow on its own: reading error traces, analyzing code across files, running diagnostic tests and implementing fixes. This is how Anthropic's article "Fix software bugs faster with Claude" (October 28, 2025) describes Claude Code, its command line tool for agentic coding.